`/corporate-legal:closing-checklist` is a skill in the corporate-legal plugin of Anthropic's claude-for-legal GitHub repository. It maintains the closing checklist for an M&A deal, with each item's status, the critical path and the number of days to close. The skill describes itself as self-updating: it ingests new items from diligence findings and schedule builds, tracks their status and surfaces what is blocking close. It is meant to run when a user says "closing checklist", "what's left to close", "checklist status" or "add to the checklist", or on a scheduled status pull.